**How do I see which proxy Claude Desktop is really using, instead of guessing?**

Open `main.log` in the logs directory of Claude Desktop on 3P (third-party inference). If a proxy is pinned from managed configuration, startup logs a line like this:

```
[egress-proxy] pinned to fixed proxy at proxy.example.com:8080; OS proxy settings ignored
```

A pinned PAC (proxy auto-configuration) script logs `pinned to PAC script at …` instead.

The proxy that the app hands to the agent, the Claude Code engine running your sessions, has its own line. It is logged the first time and whenever the proxy changes, for example:

```
Resolved system proxy for Code sessions: http://proxy.example.com:8080
```